Fatima, a wealth adviser, once received a valuation file in which the grids showing how price shifts with assumptions stayed empty until she clicked through Excel menus herself. Anthropic's dcf-model skill, in the anthropics/financial-services repository, rules that out for the discounted cash flow models Claude produces. Its sensitivity tables are simple grids of regular formulas written with openpyxl, the Python library the skill uses for standalone .xlsx files. Claude is told not to use Excel's Data Table feature, because it requires manual intervention and cannot be automated via openpyxl. When Claude runs inside Excel through Office JS, the same principles apply with Office JS calls in place of openpyxl. The skill's standard is that the tables work immediately when the model is opened, with no manual steps from the user.